# Decision guide: what a missing Claude Code event means

When an expected OpenTelemetry event from Claude Code doesn't appear in a SIEM, the right response depends on which event is missing.

**If no events arrive at all, test the pipeline.** Submit a prompt in a session that runs under the SIEM configuration, then look for `claude_code.user_prompt`. Should it fail to appear, launch Claude Code with `claude --debug-file <path>` and search the resulting log for `[3P telemetry]` lines, which report export errors from the exporters you configured.

**If only `retention_sweep` is missing, don't treat it as a failure by itself.** This event reports the sweep that enforces local transcript retention, and a machine working as intended can lack it:

- Nobody started Claude Code, so no sweep ran. The machine holds its data until the next launch.
- One session has stayed open, and Claude Code sweeps at most once per session.
- The session exited before the sweep finished, which emits nothing. A sweep that stops on an unexpected error emits nothing either.

**If `retention_sweep` is present with `result` equal to `"skipped"`, read the reason.** Unlike a missing event, this one carries an explanation: Claude Code paused the sweep, and `skip_reason` names the cause.

**If the search is for Remote Control activity, look to settings.** Remote Control can carry session content off a machine, yet it has no dedicated event, so an empty result is expected. Administrators restrict the feature with the managed setting `disableRemoteControl`.